"Upstream status first" is the second check in the fictional card-declines triage reference in anthropics/oncall-kit. It says to look at the payment processor's status feed before correlating declines with the team's own deploys. The stated reason is that two past incidents in the example coincided with deploys and were misattributed to them. In the fictional run, this ordering was an amendment: after a replay failed, the processor-status check was moved ahead of deploy correlation, and the step is marked as added on 2026-06-02.